A contractor finishing work on a wedding venue's quote generator has one ticket left: turn off the connection between the agent and the venue's private pricing server. In the Claude Console she can see the connection and read its details, yet she can't change anything about it.

Her role explains this. The connection is an MCP tunnel, the Claude Platform research preview feature that routes traffic to MCP servers in a private network. The developer role can view the **MCP tunnels** page and tunnel details but cannot change them. Archiving needs the admin role in the organization, as do creating tunnels, rotating the token, and managing certificates.

She passes the ticket to an admin, who opens `platform.claude.com/workspaces/default/resources/mcp-tunnels`, selects the tunnel's workspace, and chooses **Archive** from its row menu. The ticket should note that archiving is permanent and stops the tunnel from accepting connections immediately.